Saved conversations in a stamp collectors' catalog assistant never show more than one reference per statement. The app streams its answers and assembles a record for the history page as events arrive. Whenever a reference comes in, the code assigns it to a variable and replaces whatever was there.

In a Claude API stream, each `citations_delta` (a delta type inside `content_block_delta` events) holds a single citation object at `delta.citation`. That object is meant to be added to the `citations` list of the current `text` content block. This Python handler works on events already parsed from JSON into dictionaries:

```python
def handle(event, block):
    if event["type"] != "content_block_delta":
        return
    delta = event["delta"]
    if delta["type"] == "text_delta":
        block["text"] += delta["text"]
    elif delta["type"] == "citations_delta":
        block.setdefault("citations", []).append(delta["citation"])
```

Here `block` is the text block currently being built. Appending keeps every citation that the Messages API sends for it.